At least two years of forecasts are revised in an earnings update report: the current year, shown as old, new and change, and the following year, shown as a new estimate only. The lines include segment-level revenue, gross profit, EBITDA and operating income with their margins, net income, earnings per share on both an adjusted and a GAAP basis, and the P/E and EV/EBITDA multiples. The earnings-analysis skill, part of the earnings-reviewer plugin in the anthropics/financial-services GitHub repository, titles this table "DETAILED ESTIMATE UPDATES".